A product designer at a parcel locker company is drafting a support assistant that should call a "find my parcel" function. She doesn't write backend code, so each trial of her prompt together with that function waits for an engineer to run a script.

The Console Workbench, the part of Anthropic's Console for working on prompts, covers this case. On November 20, 2024, Anthropic added support for tool use in the Console Workbench. Tool use is the Claude API capability through which Claude calls tools that a developer provides, such as her parcel lookup.

With that support, she can open the Workbench at console.anthropic.com/workbench and try her prompt with the parcel tool there. The engineer's time is then saved for wiring the finished design into the product.